**The `system` role inside `messages`**

The `system` role can appear on a message within a Claude API conversation, and Claude reads such a message as coming from the operator:

```json
{
  "role": "system",
  "content": "Plan mode is off. You can edit files."
}
```

Only models that accept system messages support it. It lets an application issue a new instruction while the top-level system prompt is sent identically on every request, which models with preserved thinking, such as Claude Fable 5.1, need so that earlier thinking stays valid.